# Worked Example: One Edit Becomes a Standing Rule

This example follows a correction through the inbox-manager skill of Anthropic's Small Business plugin, using the skill's sample owner, Ray. The correction ends up in the shared voice profile, the record of the owner's writing style that the plugin's skills have in common.

**Step 1: read the profile.** The skill has Claude start there, because the draft carries Ray's name and owners spot voice drift between skills faster than anything else. Had there been no profile, Claude's instruction would be to write plainly and neutrally, report the gap, and not guess a personality, which would yield the generic copy Ray wants to avoid.

**Step 2: the owner edits.** Ray cuts "Sorry for the slow reply" from a routine answer. His objection matches one of the skill's own rules: no apology for a delay unless the owner is genuinely late, since apologizing by reflex in every reply trains customers to expect slowness.

**Step 3: record the edit.** The skill treats every edit as data. Claude asks what the change was about if that is not obvious, then appends it to the profile:

```
Updated: 2026-08-02 — cut "Sorry for the slow reply" from routine answers.
         Ray: "I wasn't slow, don't say I was."
```

**Step 4: apply it.** A shared profile exists so that a correction made once is never needed twice. The skill's reply-drafting reference says inbox-manager produces more owner edits than any other skill in the plugin.

The profile also outranks the skill's defaults on banned phrases. The skill lists lines never to write, such as "Touching base" and "Per my last email," because they show someone else wrote the message. An owner's own never-dos, where the profile lists them, take priority over that list.